Test debt is a category of technical debt defined by the tech-debt skill in Anthropic's Engineering plugin, found in the anthropics/knowledge-work-plugins repository on GitHub. The skill's examples of test debt are low coverage, flaky tests (tests that give inconsistent results) and missing integration tests. Its risk column for this category reads "Regressions ship".